# Service account workspace membership in the Claude API

The Claude API's beta organization endpoints include Add Workspace To Service Account, a method that gives a service account a role in a workspace. The call is `POST /v1/organizations/service_accounts/{service_account_id}/workspaces`. Its path parameter, `service_account_id`, is the ID of the service account, and the role granted is whatever the request passes as `workspace_role`.

The same link can be made from the other direction. `POST /workspaces/{workspace_id}/service_accounts` starts from the workspace, while Add Workspace To Service Account starts from the service account. The two endpoints mirror each other, and the membership they produce is the same one.

## Explicit and implicit memberships

A membership is described by a `BetaServiceAccountWorkspaceMember` object, which is what the method returns. The object's `type` is `"service_account_workspace_member"`, and it carries five other fields: `created_by_actor_id`, `implicit`, `service_account_id` (an ID tagged `svac_...`), `workspace_id` (an ID tagged `wrkspc_...`) and `workspace_role`.

The `implicit` field, a boolean or null, separates two kinds of membership. When no explicit membership exists, every service account still has an implicit membership in the default workspace, and for that membership `implicit` is true. An implicit membership has the role `workspace_user`, and it cannot be removed.

An explicit membership can have its role changed. If the service account is already an explicit member of the workspace named in the request, Add Workspace To Service Account overwrites the existing `workspace_role` with the value sent. The method therefore serves both for the first grant and for later role changes.